**Q: Will a customer get any warning before our app uses up its monthly cap, or does it come as a surprise?**

They get a warning by email. Under Linked billing, Anthropic writes to the customer organization's Admin and Billing members once spend hits 80 percent of your app's cap. With a $200 USD monthly cap, that threshold is $160.

The same members also hear from Anthropic when the connection is made and when the customer unlinks your app. These messages go to whoever holds the Admin or Billing role in the customer's organization, so tell customers to look there if they ask who was notified. Linked billing is a beta feature of Claude Platform OAuth, and its behavior can change.